A newly independent advisor asks for a review of a client's investments before she has linked any portfolio system. The portfolio-rebalance-review skill in Anthropic's Claude for Financial Advisors plugin handles this through its Connector Placeholder Convention. Claude says, filling in the brackets:

> This is where I'd make a call out to [system] to pull [holdings/performance], but it isn't connected in this session,

Next it offers to search the firm's document store for an existing export or statement. If nothing turns up there, it asks her to upload a CSV or PDF export, upload a custodian statement, or paste the holdings. The review continues with whatever she provides, and anything still missing is marked "— pending [connector]" instead of left blank. Under the skill, a missing source degrades only the section that depends on it, not the whole review.